# Decision Guide: How Much Data Can Go Into a build-dashboard File?

The build-dashboard skill (`/build-dashboard`) in Anthropic's Data Analyst plugin, from the GitHub repository anthropics/knowledge-work-plugins, writes a single HTML file with its data embedded inside. The skill's data size guidelines choose an approach by row count. Pre-aggregation, a term that they use, means summarizing the data before embedding it, for instance storing monthly revenue totals instead of raw rows.

**Fewer than 1,000 rows?** Embed the data directly in the HTML. The dashboard keeps full interactivity.

**Between 1,000 and 10,000 rows?** Embedding in the HTML is still the approach, but the charts may need pre-aggregated data.

**Between 10,000 and 100,000 rows?** Pre-aggregate server-side and embed only the aggregated data.

**More than 100,000 rows?** The guidelines call this size not suitable for a client-side dashboard. Use a BI tool or paginate instead.

## Showing the rows that are embedded

Detail rows appear in a table with the class `.data-table`, wrapped in a `.table-section`. The wrapper has `overflow-x: auto`, so a wide table scrolls sideways within it. The table's own rule is short:

```css
.data-table {
    width: 100%;
    border-collapse: collapse;
    font-size: 13px;
}
```

Header cells show uppercase text and carry `white-space: nowrap`, which keeps a label on one line, and `user-select: none`, which stops the label from being selected. Hovering over a header cell or a body row gives it the background #f8f9fa.